**Q: Which Claude apps gateway tables have personal data in them, and when is it removed?**

Two tables in the Claude apps gateway's Postgres database contain personally identifiable information (PII):

- `principal_emails` stores each principal's last-seen email, display name, and identity provider (IdP) groups.
- `principal_groups`, present from gateway v2.1.317, stores the IdP groups in each principal's tokens, by UTC day.

Both follow `admin.identity_retention_days`, which defaults to 90, but the count starts at different points. For `principal_emails`, the days run from the principal's last activity. For `principal_groups`, they run from the day that the row covers.